Halfway through a long rewrite of a museum's audio-guide scripts, a curator notices that she pasted the wrong exhibit list. The developer's web tool has a Send button and no way to halt work in progress. The tool drives Claude Managed Agents (beta) over raw HTTP, where a session is one run of an agent, so the fix is an interrupt event. It goes to the same events endpoint that receives user messages, which means the Stop button can reuse the Send button's request with a different body:

```bash
curl -X POST https://api.anthropic.com/v1/sessions/$SESSION_ID/events \
  -H "Content-Type: application/json" \
  -H "x-api-key: $ANTHROPIC_API_KEY" \
  -H "anthropic-version: 2026-10-21" \
  -H "anthropic-beta: managed-agents-2026-04-01" \
  -d '{"events": [{"type": "user.interrupt"}]}'
```

The `user.interrupt` event carries only its `type` field. It still travels inside the `events` array, like a `user.message` event does.